Claude in PowerPoint, part of the Claude add-in for Microsoft 365, reads the deck's slide master, fonts and color scheme and then builds slides that match them. The charts it generates are native and editable; they are not pasted images. It operates on whichever slide the user has selected.